`design_project_published` (`DesignProjectPublished`) is a Claude Compliance API activity in the `GET /v1/compliance/activities` feed. It records that a Claude Design template or design system was published, which makes it discoverable by everyone in its organization. `design_project_id` identifies what was published, and the optional `project_type` is either "template" or "design_system".